Claude Managed Agents and the Messages API answer different needs on Claude Platform. Managed Agents is an agent harness that comes pre-built, can be configured and runs in managed infrastructure, which suits long-running tasks and asynchronous work. The Messages API is direct model prompting access. It is the better fit when a developer writes a custom agent loop or needs fine-grained control over how Claude is called.